**Saying "no confident solution"**

When a competition math solver lacks an answer it can stand behind, it can either bluff or admit as much. The phrase "no confident solution" is what one Claude Code plugin is designed to give in place of a bluff. That plugin is math-olympiad, from Anthropic's `claude-plugins-official` marketplace, and its README names the behavior calibrated abstention.